**Claude SDK tool helpers sorted by protection of `run`**

The tool helpers for the Claude SDKs' tool runner (beta) differ in how they treat input from a tool with `eager_input_streaming`, which the server does not validate.

- Full check, with `run` never called on failing input: TypeScript `betaZodTool`, and Python `@beta_tool` on a function with typed parameters.
- Missing required field gets through: Java annotated classes, Go struct tags, Ruby `BaseTool`.
- `run` receives whatever was parsed: TypeScript `betaTool()`, PHP `BetaRunnableTool`.

Only the first group can be relied on without extra validation code.